Samuel manages tooling for a team that writes warehouse robotics software. He plans to have Bedrock's filters examine only what engineers type, and he assumes polite, ordinary coding requests can't trip them, so he is tempted to skip the trial run.

The trial is still needed. In the Claude apps gateway, `input_tagging: user_messages` in a Bedrock upstream's `guardrail` block adds Amazon Bedrock guardrail input tags to text in every `user` message. Those messages aren't limited to typed prompts. They can also hold text that Claude Code adds, such as system reminders.

```yaml
    guardrail:
      id: gr-abc123
      version: "1"
      input_tagging: user_messages
```

Samuel should set this on a test gateway, restart it, send everyday Claude Code requests, and check that they aren't blocked before changing the gateway that developers use. The gateway server must run Claude Code v2.1.316 or later to accept the key.